Three teams at Kenji's company have each explained to Claude, in their own Slack channels, that the billing API needs a particular auth header and returns results in pages. Kenji, a site reliability engineer, is tired of watching the same lesson get retaught.

That knowledge belongs in the Claude Tag skills repository, a git repository of skills, which are instructions that teach Claude a tool or a process. The repository is the place for reusable material: how to call a specific API correctly, a runbook that any team would reuse, and tool-specific gotchas such as auth headers, pagination and rate limits. Skills there reach every channel under the scope.

Claude won't open skill pull requests unprompted, so once it has write access Kenji asks:

```text
@Claude open a PR to the skills repo so the billing skill covers the auth header and pagination.
```